# Reference card: mid-conversation changes on the Claude Messages API

Use this card when a conversation is already in the prompt cache and something about it has to change. The cache lets a request read its unchanged opening portion cheaply. An invalidating change forces the affected portion to be written again.

| You want to change | Form that breaks the cache | Form sent in a message |
| --- | --- | --- |
| Instructions | Editing the system prompt | Mid-conversation system message |
| Effort | Changing top-level `effort` | Per-message effort (beta) |
| Available tools | Editing `tools` | Add, remove, or turn off tools (beta) |

**Conditions**

- Mid-conversation system messages and per-message effort each have their own list of supported models. Check yours against both.
- On a model that runs the prefix check, which can reject edits to the system prompt or `tools` with a 400 error, add a tool through a message and leave the request's `tools` untouched.

**Other changes that invalidate the cache**

- The thinking configuration.
- The `speed` setting.
- The output format (structured outputs), for that conversation.

**Measured difference**

Anthropic tried the first two rows both ways on Claude Fable 5.1, Claude Opus 5.5 and Claude Sonnet 5.5 through the Messages API. The cached conversation ran to about 100,000 tokens and included the model's first reply with its thinking.

| Change | Highest cost | Multiple of the message form |
| --- | --- | --- |
| System prompt edit | $1.26 USD | About 25 to 50 times |
| Top-level effort change | $1.02 USD | 20 to 40 times |
| Either change in a message | $0.026 USD | Baseline |